Per-origin namespaces are how SEP-2640, the Final MCP Skills Extension proposal created 2026-04-23, handles skills from different origins that share a `name`. An origin can be an MCP server or the host's own filesystem skills. Hosts MUST resolve the name within its origin's namespace and identify servers by a label the host assigns. A skill served over MCP MUST NOT silently shadow a same-named skill from any other origin, and it MUST NOT be silently substituted for one.